An auction house once abbreviated "antiques" in the name of its agent's valuation lookup, calling it `ant__estimate_value`. Cataloguers with a session already open carry on working, while anyone who starts a fresh one gets a 400 error.

The split matches how Claude Managed Agents (beta, header `managed-agents-2026-04-01`) treats the `ant__` prefix. New custom tools, the operations that your application defines and runs, can't use it, but a tool that already exists might still carry it. Sessions that already exist aren't affected by the rule. A new session is refused with a 400 error if such a tool is on the session's agent, judged after any overrides have been applied.

To get new sessions starting, the developer updates the agent and sends `tools` without the old name, either removing the tool or renaming it, for example to `antiques_estimate_value`.